# Worked example: reviewing a merchant agent proposal

A team building on Anthropic's `anthropics/commerce-agents` repository drafts a plan for its merchant agent. A reviewer checks each item against the commerce-architecture skill of the commerce-builder Claude Code plugin.

**Proposal 1: "Make an ad hoc second model call from inside a tool."** The reference design allows a second model call in a single form, a `DelegateExtension` from `commerce_common/delegation.py`. The reviewer asks for the call to be rewritten as one.

**Proposal 2: "Tell the model in the prompt not to delegate too often."** The skill says that a cap or a permission must not be enforced in prompt text alone, and that it belongs in the executor or the backend. For delegates the cap already exists in code: `_run_delegate` in `commerce_common/execution.py` limits calls per turn to `max_delegate_calls_per_turn`.

**Proposal 3: "Run the delegate on the same model as the main loop."** No second model name is needed. `analysis_model`, a field of `MerchantAgentConfig` in `merchant_agent/config.py`, selects the model that runs the delegate, and setting it to `None` means that `model` is used.

**Proposal 4: "Have the model write the price shown in a component."** The reviewer rejects this. The skill says not to let the model author a price, a figure, or a term; components are joined from server records, a subject handled by the commerce-ui-tools skill.

Only the third proposal passes unchanged.